**I want each Managed Agents session in my self-hosted environment to get its own fresh container. Can the `ant` CLI do that?**

Yes, through the `--on-work <script>` flag of `ant beta:worker poll`. The poller runs your script for each work item, and the script can start a new container for that session.

```sh
ant beta:worker poll --environment-id env_... --on-work <script>
```

Inside the container, the entrypoint is a different subcommand, `run`:

```sh
ant beta:worker run --workdir <dir>
```

Pick another entrypoint when the session needs memory stores. The CLI worker does not mount them, so run the SDK worker in the container in that case, using `EnvironmentWorker.handle_item()`, which services one already-claimed work item without polling.